Anthropic receives a JWT from the Claude Platform on AWS gateway, and the gateway gets that JWT by calling AWS STS under the caller's own identity. The caller must therefore be permitted to make that STS call. Nothing extra is needed for an administrator or for a principal attached to `AnthropicFullAccess`, `AnthropicLimitedAccess` or `AnthropicReadOnlyAccess`. Authors of custom policies must add the permissions themselves by allowing `sts:GetWebIdentityToken` and `sts:TagGetWebIdentityToken`.